**The new Claude experience**

The new Claude experience combines chat and Claude Cowork. Pro, Max, and Ultra plans have it, while Team and Enterprise plans have it where Chat and Cowork unified is turned on. You can recognize it by the message box, which no longer offers "Chat" and "Cowork" options. Some steps for working with Cowork projects may look different in this experience.